**Q: I'm new to the Message Batches API. What's the minimum I have to put in each request's `params`?**

Three fields are required in the `params` object of each request sent to `POST /v1/messages/batches`:

- `max_tokens`, the maximum number of tokens to generate
- `messages`, the input conversation
- `model`, the model that will complete the prompt

Optional fields include `cache_control`, `container`, `diagnostics`, `inference_geo`, `metadata`, `output_config`, `service_tier`, `speed`, `stop_sequences`, `stream`, `system` and `thinking`. A first batch can leave all of those out. Remember that `params` is only half of each request item: next to it goes a `custom_id` string that is unique within the Message Batch.